**Can a correct answer get full credit here?**

Before a full pass, the builder of a Claude API eval should know whether the pipeline recognizes a right answer when it receives one. The way to find out is to push something already known to be good from end to end: the reference answers themselves, or a variant expected to land near 100%. A failure points at the scaffolding or the scoring code. This known-good trial is called the oracle.